**Q: I set my project in gcloud, so I figured the Python client would pick everything up. What else does `AnthropicGoogleCloud` need?**

The Python SDK client for Claude Models on Google Cloud (Anthropic managed) needs your project ID and your workspace ID, supplied in two environment variables. The workspace ID starts with `wrkspc_` and comes from the one-time project setup, which an admin usually does. Replace these placeholders with your own values:

```bash
export ANTHROPIC_GOOGLE_CLOUD_PROJECT="my-project-id"
export ANTHROPIC_GOOGLE_CLOUD_WORKSPACE_ID="wrkspc_01AbCdEf23GhIj"
```

Run your Python code in the same terminal where you set them. If the client reports that the workspace ID is missing, set both variables again in that terminal. Claude Code doesn't need this step, since it reads both IDs from its own settings file.